An auditor reviewing a valuation model needs to tell quickly which numbers someone typed in and which were calculated. In the last workbook she saw, every figure was black and she had to click through cell by cell.

The dcf-model skill in Anthropic's anthropics/financial-services repository makes three font colors from the `xlsx` skill mandatory:

- Blue text (RGB 0,0,255) for all hardcoded inputs, such as stock price, shares, historical data and assumptions.
- Black text (RGB 0,0,0) for all formulas and calculations.
- Green text (RGB 0,128,0) for links to other sheets, such as references to the WACC (cost of capital) sheet.

The skill says that without this distinction inputs cannot be told from formulas and auditing becomes impossible. Its principle is that font color shows what a cell is (input, formula or link), while fill color shows where it is (header, data or output).